Noor maintains an internal bot that handles team transfers at a retail company. When an analyst moves from pricing to supply chain, the bot should check, edit or end that one person's place in the pricing workspace of the company's Anthropic organization. Her helper function always passes the workspace ID first.

That order is wrong for single members. In the Anthropic TypeScript SDK, the beta methods `retrieve`, `update` and `remove` under `client.beta.organization.workspaces.members` take the user ID as first argument, not the workspace ID. All three use /v1/organizations/workspaces/{workspace_id}/members/{user_id}.

```ts
// client: the SDK client; params: the request parameters
const members = client.beta.organization.workspaces.members;

await members.retrieve(userID, { ...params }); // GET, returns BetaWorkspaceMember
await members.update(userID, { ...params });   // POST, returns BetaWorkspaceMember
await members.remove(userID, { ...params });   // DELETE, returns MemberRemoveResponse
```

Only `list` and `add` on this resource start with the workspace ID, so Noor splits her helper in two.